`--agent`, `--environment-id` and `--title` are the flags that give `ant beta:sessions create` an agent ID, an environment ID and a title for a new Claude Managed Agents session. Appending `--transform id -r` makes Anthropic's `ant` CLI print just the session ID. Both input IDs can be read from `claude-lock.json`, whose `resources` keys are file paths as the `ant apply` plan prints them.

```sh
AGENT_ID=$(jq -r '.resources["./agents/summarizer.md"].id' claude-lock.json)
ENV_ID=$(jq -r '.resources["./environments/cloud.yaml"].id' claude-lock.json)
SID=$(ant beta:sessions create --agent "$AGENT_ID" --environment-id "$ENV_ID" --title "Task" --transform id -r)
```